# Worked Example: Improving a cloud-deploy Skill with skill-creator

The skill-creator skill in Anthropic's anthropics/claude-plugins-official repository uses `cloud-deploy/` as its illustration of a skill that supports several variants. This example applies skill-creator's rules to improving such a skill.

**The skill itself.** Like any skill, `cloud-deploy/` is a directory whose one required file is SKILL.md: YAML frontmatter with a required name and description, then Markdown instructions. Here those instructions hold the workflow and the selection logic. The variant material sits in `references/`, the optional folder for documents loaded into context as needed, as `aws.md`, `gcp.md` and `azure.md`. Organizing by variant in this way is recommended so that Claude reads just the reference file that applies. The skill could also carry the other optional folders: `scripts/` for executable code handling deterministic or repetitive tasks, and `assets/` for templates, icons, fonts and other files used in output.

**The workspace.** Test results belong in `<skill-name>-workspace/`, so they go in `cloud-deploy-workspace/`, next to the skill directory and not inside it. The first round of results lands in `iteration-1/`, the next in `iteration-2/`, and each test case has its own directory within the iteration. These are made as they become necessary, not in advance.

**The baseline.** Because the skill already exists, the comparison run uses its old version. Before any edits, Claude copies it with the command `cp -r <skill-path> <workspace>/skill-snapshot/`, producing `cloud-deploy-workspace/skill-snapshot/`. The baseline subagent is pointed at that snapshot, gets the same prompt as the run using the edited skill, and saves to `old_skill/outputs/`.

Had `cloud-deploy` been a brand-new skill, the baseline would instead run the prompt with no skill path at all and save to `without_skill/outputs/`.